Token usage and USD cost across a date range, either over time or per user, can be read from four [Legacy] GET endpoints under `/v1/organizations/analytics/` in the Claude API. Tokens over time come from `usage_report` (Get Token Usage Over Time), and tokens per user from `user_usage_report` (Get Per-User Token Usage). Cost over time comes from `cost_report` (Get Cost Over Time), and cost per user from `user_cost_report` (Get Per-User Cost).